One client ID is enough for a developer who accepts Claude accounts in a connector and also in an app or website, since both use the same registered OAuth app. The identity provider for those logins is Anthropic, in the role of OpenID provider. Every login follows the OpenID Connect authorization code flow with PKCE (Proof Key for Code Exchange). The system underneath is Claude Platform OAuth, which the Sign in with Claude beta uses.